Default enforcement of the check on edited conversation history, on the Claude API, Vertex and Foundry, is the API behavior that separates the verified-access version of Claude Fable 5.1 from Claude Fable 5.1 itself. That version is Claude Mythos 5.1, ID `claude-mythos-5-1`, and it is absent from Claude Platform on AWS. Teams starting a new project have newer options: `claude-mythos-5-2` if their organization holds access to it, or `claude-fable-5-2` if it does not.